**Finding out when MCP last broke compatibility**

To learn when the Model Context Protocol (MCP) last changed in a way that was not backwards compatible, read the protocol version itself. MCP names its versions with dates written as year, month and day, and that date records the most recent backwards incompatible change. This string, following the pattern `YYYY-MM-DD`, is the protocol's version identifier. In `2026-07-28`, the date is July 28, 2026.